**Limits of `prUrlTemplate` in Claude Code**

`prUrlTemplate`, the setting that points pull request links at an internal code-review tool, reaches only the links Claude Code renders itself, namely those in the footer badge and tool-result summaries. Three things fall outside it. A PR number that Claude writes in a message, such as `#123`, remains exactly as Claude wrote it. GitLab merge request links keep their GitLab URL on both surfaces. Any URL lacking the `/pull/<number>` shape is left unchanged.